Requests for thinking titles, the Claude Messages API's beta status lines about what Claude is working on, can go wrong loudly or quietly. The loud case is a missing header: `thinking.display` set to `"titles"` without `thinking-display-titles-2026-12-01` gets a 400 error. The quiet case is a request that is unable to receive titles, a non-streaming call being one example. There the API handles `"titles"` as though the value were `"omitted"`, so no status lines come back.